**Q: How does catalog-listings define a search-friendly title?**

For the catalog-listings skill, part of the merchant agent in Anthropic's anthropics/commerce-agents repository, search-friendliness is a matter of which facts from the listing record the title carries. The skill tells Claude to bring forward the words a buyer would type, and it gives a capacity, a material and a size as examples. Filler that carries none of those facts is to be dropped. Since the definition is tied to record facts, improving a title under this skill means choosing among things the record already states and giving them a place in the title.